**Does order matter? I planned to sign the person out of Claude Enterprise right away when a tablet goes missing, then ask IT to deal with SSO later.**

Order matters, and your plan has it backward. Start with your identity provider: sign the person out there, or disable their account. Only then sign them out of Claude, either with the Admin API's beta endpoint `POST /v1/organizations/users/{user_id}/sign_out` or with an owner's **Sign out everywhere** action in claude.ai organization settings.

If you skip the identity provider step, whoever holds the tablet can sign in to Claude again. They have two routes: the identity provider session on the device, or the person's mailbox. Ending the Claude sessions first leaves those routes open until IT acts.